`[PENDING]` on a field in `~/.claude/plugins/config/claude-for-legal/corporate-legal/CLAUDE.md` marks a question left unanswered when setup was paused, and it is a different marker from `[PLACEHOLDER]`. Such a partial file begins with `<!-- SETUP PAUSED AT: [section name] — run /corporate-legal:cold-start-interview to resume -->`. Progress is saved this way when the user says "stop," "pause" or "let me come back to this," as directed by the `cold-start-interview` skill of the corporate-legal plugin in Anthropic's claude-for-legal repository.